# Questions and answers on one PreModelSwitch payload

Before Claude Code (v2.1.251 or later) applies a requested model switch, it sends JSON to any matching `PreModelSwitch` hook. This excerpt comes from `/model opus` in a session running Sonnet 5:

```json
{
  "hook_event_name": "PreModelSwitch",
  "from_model": "claude-sonnet-5",
  "to_model": "claude-opus-5",
  "requested_model": "opus",
  "context_tokens": 182340,
  "prompt_cache_warm": true,
  "cache_ttl": "5m",
  "estimated_cache_write_usd": 1.1396,
  "pricing": "catalog"
}
```

**Why do `requested_model` and `to_model` differ?** The first repeats what the request named, here the alias `opus`. It can also be a full model ID, or `null` for a request for the default model. The second is the model ID the session is moving to, and the matcher compares against its canonical name. `from_model` is the ID being replaced.

**What is lost by switching now?** The boolean `prompt_cache_warm` is `true`, so the prompt cache on Sonnet 5 is likely still warm, and the switch forfeits it.

**What does `"5m"` refer to?** It is the prompt cache lifetime of the main conversation at the time of this switch. The only other value is `"1h"`.

**Is 1.1396 the price of the next turn?** No. It estimates, in US dollars, the cost of writing the `context_tokens` to the new model's prompt cache at the `cache_ttl` rate, and the next response is excluded. The server may not have to re-cache the entire context, which is why the number is only an estimate.

**Whose prices are used?** `pricing` answers that. `"catalog"` is list price, `"configured"` appears when the organization has configured its own rates, and `"default"` marks an assumed rate used because the new model has no known price.